A travel-booking assistant lets Claude call a flight-search tool, and its developer has set `strict: true` on that tool. A teammate writing the system overview knows how data retention works for schema-shaped responses and asks whether this tool setting follows different rules.

It follows the same ones. Setting `strict: true` on tools in the Claude API is called strict tool use, and it runs through the same grammar pipeline as structured outputs, the feature that makes Claude's response follow a JSON schema. For that reason the qualified zero data retention (ZDR) terms of structured outputs cover strict tool use too. Prompts and Claude's outputs are not stored. Only the JSON schema is cached, for up to 24 hours since last use. Restrictions apply to Covered Models.

The overview can describe both features in a single retention entry.